A travel-itinerary company wants a monthly ceiling on Claude spending, with every administrator emailed when it is hit. The developer looks for an "all admins" option in the Claude Console and finds only a place to enter addresses.

On Claude Platform on AWS, role-based recipients such as all admins aren't available, so she lists the addresses herself. The step is mandatory: a spend limit needs at least one email recipient.

Two spots on `platform.claude.com/spending/spend-limits` accept recipients. An address added to **Email recipients** under **Organization limit** satisfies the requirement for both organization limits and workspace limits. If she only wants to limit one workspace, a recipient under **Workspace limits** is sufficient. Since she plans limits of both kinds, she adds the addresses under **Organization limit** and then sets the limits with the Admin role.